A solo developer building a farm-sensor dashboard has started a shell script that creates certificates for her tunnel by hand, and she keeps rechecking extensions and key sizes.

Unless she needs her own PKI (a certificate-issuing system she runs herself), the script is unnecessary. MCP tunnels on Claude Platform (research preview) include a setup component, shipped as the `setup` binary inside the `mcp-proxy` image, that generates compliant certificates automatically. It produces an ECDSA P-256 CA valid for 5 years and an RSA 4096-bit server certificate with a wildcard Subject Alternative Name, valid for 90 days. With Compose, the subcommand that generates both and registers the CA runs as follows, given its required settings such as the API URL and Workload Identity Federation variables:

```
docker compose run --rm setup init
```

The detailed certificate requirements apply only to people issuing certificates through their own PKI.